An infrastructure architect keeps hearing from colleagues that a correct answer is all a support model needs. She suspects that speed and capacity matter just as much, and SK Telecom (SKT) supports her view. Describing SKT's work with Claude on Amazon Bedrock, Eric Davis, Head of AI Tech Collaboration Group at SKT, said, "We dedicated a lot of effort with Bedrock in terms of getting the performance there." He added, "Performance wasn't just about model accuracy—the throughput and latency had to meet our standards." Throughput refers to how much work the system handles, and latency to how long a response takes. In Anthropic's case study, the Amazon Bedrock integration was the final breakthrough among SKT's three reasons for selecting Claude, following brand safety and natural communication.